**Q: As I remember it, a Claude project fills up and then refuses any more files. Should I still be rationing what I upload?**

That describes how projects worked previously. A Claude project's knowledge capacity used to be tied to the context window, the amount of content Claude can load at once, and after reaching that threshold it wasn't possible to add more.

On paid plans (Pro, Max, Ultra, Team, and Enterprise), retrieval augmented generation (RAG) changes this. With RAG, Claude searches your uploaded documents for relevant information rather than loading all of them, so you can continue adding knowledge beyond the old limit while the project keeps its full functionality. Capacity is still finite: RAG expands it by up to 10x.